Composition and inheritance are both supported for sharing structure between Java schema classes in the Claude Java SDK, and they give structured outputs different JSON shapes. Composition means that a class has fields of other class types, and each such field becomes a nested object. Inheritance means `Derived extends Base`, and the properties of both classes appear together in a single flat object.

```java
static class Engine { public String fuel; }

static class Car { public Engine engine; }
// {"engine": {"fuel": "diesel"}}

static class Turbo extends Engine { public String boost; }
// {"fuel": "diesel", "boost": "high"}
```